**I've got a dozen AI tools to register and haven't worked out the EU AI Act classification for any of them. What's the minimum I must give ai-inventory to add one?**

Five fields are enough. The Add flow of the ai-inventory skill, part of the ai-governance-legal plugin in Anthropic's claude-for-legal repository, requires `name`, `owner`, `description`, `status` and `eu_nexus`, the last recording the system's connection to the EU/EEA. Claude asks for them one at a time or accepts a paste. Status takes one of four values: `planned`, `in_development`, `in_production` or `deprecated`. Everything else can be deferred, and classification can wait until you run:

```
/ai-governance-legal:ai-inventory classify <id>
```